**Q: My CDK deploy of the Long-Horizon Coding Agent demo fails with VPC-not-found errors. I suspect the `AWS_REGION` I exported in my shell is sending it to the wrong region. Plausible?**

Yes, that exact failure is recorded in LEARNINGS.md of anthropics/riv2025-long-horizon-coding-agent-demo. During a deployment to a new AWS account, a shell session had `AWS_REGION` exported to a region other than the target. CDK picked the variable up, tried to deploy there and failed with VPC-not-found errors.

There are two fixes. You can always override the region explicitly when running CDK commands, with `<REGION>` replaced by your target region, for example `us-east-1`:

```bash
make deploy-infra AWS_REGION=<REGION>
```

Or you can clear the shell variable first:

```bash
unset AWS_REGION
```